The SPC drift check is the first pattern check in the root-cause-capa skill of Claude for Manufacturing; SPC means statistical process control. It plots the measured characteristic across the run, and the runs preceding it, against computed control limits. Looking only for points outside those limits is not enough under the skill's instructions. The check also applies the standard run rules: a run of consecutive points on one side of the centre, a sustained trend, and points beyond two sigma. The output must say which rule triggered.